Next month a plant-care app built on Claude Sonnet 5.6 goes from English only to six languages. Its developer wants a short review checklist for the prompts before launch.

Three best practices cover multilingual content on Claude Platform:

1. **Clear language context.** Claude can detect the target language automatically, but stating the input and output languages explicitly improves reliability.
2. **Native scripts.** Text should be submitted in its own script, not transliterated, for optimal results.
3. **Cultural context.** Effective communication often needs cultural and regional awareness beyond pure translation.

General prompt engineering guidance applies too and further improves output quality.

For the plant app, she checks that each system prompt names its languages, that Korean questions reach Claude in Hangul, and that watering advice is prompted with the reader's region in mind. Then she reviews the same prompts against general prompting technique.